**Design note: MCP infrastructure topics after the stateless core**

The 2026-07-28 release of the Model Context Protocol (MCP) moved the protocol to a stateless core. That change reshaped two infrastructure topics of the MCP Enterprise Interest Group (Enterprise IG), the community group that documents what enterprises still need from the protocol in production.

*Gateways and proxies.* The Enterprise IG documents deployments in which MCP traffic passes through API gateways, load balancers, reverse proxies and security proxies. Session affinity is no longer the center of this topic. Attention has moved to three gaps that persist in a stateless model: propagating headers and context, handing authorization off across proxies, and enforcing policy at the gateway.

*Scalability and resilience.* The stateless core enables horizontal scaling without sticky sessions, that is, without pinning a client to one server instance. For MCP running across regions and availability zones, the group therefore concentrates on failover, load distribution and reliability for mission-critical deployments.

Two further topics complete the infrastructure picture.

*Enterprise architecture.* The group's scope includes defining how MCP fits into the wider architecture of an enterprise. That covers integration with existing middleware, with data platforms and with agent orchestration layers.

*Configuration portability and deployment.* Here the group discusses what makes it hard to deploy MCP servers across heterogeneous client environments. Multi-tenant configuration patterns and rollout practices at enterprise scale belong to the same topic.

An architect sorting open questions can use these four headings: traffic through intermediaries, behavior under scale and failure, placement among existing systems, and configuration across clients and tenants.